**What `claude agents` displays**

`claude agents` opens agent view, a research-preview screen in Claude Code that fills the whole terminal. It lists every background session, grouped by state, and puts pinned sessions and the ones that need you at the top.

```bash
claude agents
```

A row carries three pieces of information: the session's name, what it is currently doing, and its age. The age is measured from the moment the session was created. Once a session finishes, the number stops advancing and shows how long the run took.